**Claude Enterprise CMEK: one key, whole organization**

Claude Enterprise applies a customer-managed encryption key (CMEK) to the entire organization and accepts only one key. Adding it, for instance from Azure Key Vault, is final: you can't remove it from the organization, and you can't replace it. If the key is deleted, Anthropic has no way to recover the data it protects. Claude Platform differs in scope, since a key there is attached to a workspace.